**I switched off Claude Design [standalone] for one of our custom roles, but those people are still making designs inside their conversations. Is the toggle broken?**

The toggle covers less than you expected. Custom roles on Claude Enterprise plans have two separate Claude Design capabilities. Claude Design [standalone] governs access to the standalone product at claude.ai/design and nothing else.

Creating designs with Claude Design in conversations and in the Artifacts tab falls under a different capability called Design, which is listed under Artifacts. Turn Design off in the role to stop those members from creating designs there, and check their other custom roles, because a grant from any one of them is enough. Members without Design can still open, comment on, and use designs shared with them.